**PDF contract plus retrieved clauses in the same user turn**

*After hitting an error inside a tool result, I assumed Claude API `search_result` blocks always have to travel alone. Now I want one message with a document, three retrieved clauses and my question. Must I split it up?*

One message is enough. A `search_result` block (your own content, labeled with a `source` and `title` so Claude can cite it) may share a Messages API user message with any other content block. A `text` question, image blocks and document blocks can all sit next to it.

The rule you ran into covers `tool_result` content only: there, one `search_result` means every block must be a `search_result`. Managed Agents also differs, because it accepts search results only in tool results and not in `user.message` events.